**Removing a memory store on Amazon Bedrock**

To get rid of a memory store when using the Claude API through Amazon Bedrock, send an HTTP DELETE request to that store's own path, which begins with `/anthropic/v1/memory_stores/` and ends with the store's ID. Check the ID before sending, because there is no way to reverse the removal afterward. The beta endpoint that handles this request is named Delete a Memory Store, and its full route is:

```
DELETE /anthropic/v1/memory_stores/{memory_store_id}
```